**Commands to scaffold the Python MCP client project? I switch between a Mac and a Windows box.**

The Model Context Protocol (MCP) client tutorial for Python (docs version 2026-07-28) sets the project up with `uv`. On macOS or Linux:

```bash
uv init mcp-client
cd mcp-client
uv venv
source .venv/bin/activate
uv add mcp anthropic python-dotenv
touch client.py
```

On Windows, in PowerShell:

```powershell
uv init mcp-client
cd mcp-client
uv venv
.venv\Scripts\activate
uv add mcp anthropic python-dotenv
new-item client.py
```

Only two lines differ. Windows activates the virtual environment with `.venv\Scripts\activate` and creates the main file with `new-item client.py`. Creating the project, making the environment, and installing `mcp`, `anthropic` and `python-dotenv` use identical commands on all three systems.